The Runway Dev plugin in the Claude marketplace lists 21 tools. Besides those for Model Routers, avatars and avatar knowledge documents, seven remain: `list_models`, `list_projects`, `get_task`, `get_task_routing`, `get_credit_balance`, `get_workflows_setup_guide` and `whoami`. The plugin connects a coding agent to a Runway Dev account, which a developer needs in order to access project resources.